Between meetings, a general counsel has about thirty seconds for a long review of a customer-support drafting tool. She needs to know what it does, whether it can ship, and how risky it is.

The executive summary in the default template of the aia-generation skill (ai-governance-legal plugin, repository anthropics/claude-for-legal) is limited to two sentences: what the AI does and whether it is okay to deploy. The template's own example reads: "This system uses a third-party LLM to draft initial responses to customer support tickets before human agent review. Processing is consistent with the company's AI policy; three conditions required before production deployment."

An overall risk rating follows on a four-level scale: 🟢 Low, 🟡 Medium, 🟠 High or 🔴 Very high. This default layout is used when the team's own assessment structure was not captured.